**Can our Go and Rust tools share one approach: search the error string for the code?**

That works for Go and misses in Rust. When the Admin API refuses a request for Enterprise Frontier Safeguards (EFS, in beta) customer-owned storage, the Anthropic Go SDK fails with an error whose text holds the entire response body, so `error.details.error_code` can be found there. Java, PHP and Ruby behave the same way. The Anthropic Rust SDK is the exception, because its error text doesn't include the body. In Rust, call `error_code()` on the API error to read the code. A check for `organization_not_eligible`, which means that customer-owned storage isn't available to your organization, therefore needs its own implementation in Rust.